`claude_plugin_archive_accessed` is the Compliance API Activity Feed event for downloading the archive of a member-owned plugin, the files of one of its versions, in a Claude Enterprise organization. A record of the download is not guaranteed. No other read through the Plugins API is recorded on the feed, so listing plugins or looking up a version leaves no event.